Claude Docs locks nothing while Claude is working on a doc. People with edit access can click into the doc and type at the same time as Claude and as each other. Changes save automatically and appear in real time for everyone who has the doc open. You can also ask for changes in the conversation, such as "Tighten the intro and add a risks section," and Claude edits the doc and tells you what changed.